An agent has been working on a task for an hour, and its developer now wants the complete record: the user turns, the tool results and the status updates. That record is available, since the service running the session retains those messages and lets the application retrieve all of them. This retained record is the event history of Claude Managed Agents, Anthropic's beta harness for long-running and asynchronous work.